The Promptfoo configuration and `data/results.csv` that ship with the Claude Cookbook guide "Classification with Claude" were recorded with `claude-haiku-4-5` at five temperature settings: 0.0, 0.2, 0.4, 0.6 and 0.8. Promptfoo is the open-source evaluation toolkit that runs the guide's prompt tests. Current Claude models no longer accept `temperature`, so that axis applies only to the recorded run. To re-run the evaluation on Claude Haiku 5.5, drop the temperature lines from the configuration and compare models instead.